Kwame is a sighted developer who is about to pair with a blind colleague for an afternoon. They will share his machine, and his colleague's screen reader has to follow what Claude Code prints. Kwame does not want to edit a configuration file or alter how his later sessions look; he needs plain output this one time.

A command-line flag fits. Claude Code's screen reader mode replaces visual embellishments with plain, sequential text plus labels and cues, and the flag enables it for one session:

```
claude --ax-screen-reader
```

His installation must be Claude Code version 2.1.181 or later. If the pairing became a habit, `CLAUDE_AX_SCREEN_READER=1` would cover every session in a terminal, and a settings entry would make it permanent.